The Enterprise AI Transformation Guide from Anthropic names five functional areas for companies to consider when mapping high-impact AI use cases: engineering, legal, marketing, finance and customer support. It describes these areas as key and popular, and says that teams at Rakuten, Intuit, Thomson Reuters and Amazon have chosen them as their pilot projects.